Eighty percent of colleagues' time was going to literature searches, data preprocessing and protocol adaptation, by the observation of a group of Stanford researchers described in an Anthropic case study. Datasets were also going unexplored because there was too much for people to process. The group decided that incremental improvements were not enough and that an autonomous AI agent covering all kinds of research tasks was required. Their project is Biomni, built on Claude.